Fast mode, pre-warming, a longer cache duration, keep-alives, hedged requests, concurrent subagents, a larger model and a higher effort level share one trait as Claude API latency levers: each costs extra money. A lever here means a change that may shorten how long a user or caller waits. Weighing one of these eight takes two figures set side by side, namely what a task costs today and what the lever would add on top. The added amount comes from the lever's current documentation page.